On a machine with no browser, the way to follow a Claude Managed Agents session with the ant CLI (1.32.0 or later) is the terminal view, because another computer cannot connect to the viewer's local server. Where a browser exists, the viewer page talks solely to the `ant` process on that machine, which performs the API calls, so credentials never leave the CLI. This local design describes the `--web` option of `ant beta:sessions connect`.